Priya runs the platform team at a logistics company, and she keeps a spreadsheet of which service accounts belong to the "dispatch" workspace in her Anthropic organization. The spreadsheet drifts out of date, so she wants the answer from the API instead.

The Claude API has an endpoint for this, List Service Account Workspace Members, which sits among the beta organization endpoints. It lists the service accounts that are members of one workspace:

```
GET /v1/organizations/workspaces/{workspace_id}/service_accounts
```

Priya puts the workspace's ID in place of `{workspace_id}` and authenticates with an OAuth access token that has the `org:admin` scope, because Admin API keys are not accepted. The list leaves out memberships of archived service accounts and the implicit default-workspace membership, and an archived workspace returns 400.